**Giving a colleague a plugin you made in Claude**

A plugin you created or uploaded in Claude's Customize menu can go to coworkers without sending a file, provided your organization has plugin sharing turned on. Marketplace plugins are excluded. Team and Enterprise users can pick individual colleagues, and Enterprise users can pick an existing group if the Share with groups toggle is enabled. To do it, go to Customize > Plugins, find your plugin, click the "..." menu beside it, and select "Share."